**I'm writing error handling around the Claude API call that denies connector requests. Which error codes should I branch on, and where do they appear?**

Read `error.details.error_code` in the response body. Deny Connector Request (`POST /v1/organizations/connector_requests/{directory_connector_id}/deny`) has four specific codes:

| Code | HTTP status |
| --- | --- |
| `connector_request_approved` | 400 |
| `too_many_connector_requests` | 400 |
| `sandbox_egress_restricted` | 403 |
| `block_not_recorded` | 503 |

Two codes share status 400, so the status alone won't tell them apart. The endpoint can also return the API's general HTTP errors, which calls for a fallback branch. Omitting the `anthropic-beta: ce-connectors-2026-09-16` header yields `404`. The Connectors API is a beta for Claude Enterprise organizations only, excluding those with HIPAA readiness enabled.